A travel company is moving its support staff to unified Claude, the experience that combines chat and Claude Cowork in one conversation. Its administrator, Amara, wants those staff on lighter settings there, but the developers who use other Claude products must not notice any change.

Efficient mode in Claude Enterprise is built for that. It keeps unified Claude on Sonnet and Haiku models, and it starts new sessions at low effort, which uses fewer tokens than higher effort levels. Amara can turn it on for the whole organization or only for specific custom roles, which are roles that set the features members can access. Applying it to the support team's role leaves everyone else as they were.

Its scope is limited to unified Claude. Other products aren't affected, so it won't reduce spend coming from them. Changing spend controls requires the Owner or Primary Owner role.